**5%, 80% and 15%: default sample size assumptions**

A 5% Type I error rate, 80% power and a 15% expected dropout rate are the assumptions applied when a user chooses not to customize the optional statistical parameters. Written as command-line values they are 0.05, 0.80 and 0.15, and a value given by the user replaces the matching default. These figures fill the `--alpha`, `--power` and `--dropout` flags of `scripts/sample_size_calculator.py` in the clinical-trial-protocol skill, part of the anthropics/life-sciences GitHub repository.

```bash
  --alpha [user provided or 0.05] \
  --power [user provided or 0.80] \
  --dropout [user provided or 0.15] \
```